Because the headers of the Zoom Video SDK for Linux are nested and use relative includes for the `helpers/` folder, a CMake project lists the SDK's own header directory in addition to the top-level `include` directory. The extra entry is this line:

```cmake
${CMAKE_SOURCE_DIR}/include/zoom_video_sdk  # For helpers/ relative includes
```

It goes next to `${CMAKE_SOURCE_DIR}/include` inside `include_directories`, a pairing that the `video-sdk/linux` skill of the Zoom plugin for Claude flags as critical.